A computer science student named Aiko is building a study-group app for her capstone project. Her screens are done, and she wants the smallest piece of code that puts a classmate into a Zoom video session from a phone.

The partner-built Zoom plugin for Claude, found in the anthropics/knowledge-work-plugins repository, shows a minimal join call for the Zoom Video SDK on React Native. It is an awaited `zoom.joinSession` with one config object of six fields:

```ts
await zoom.joinSession({
  sessionName: 'my-session',
  token: '<VIDEO_SDK_JWT>',
  userName: 'Mobile User',
  audioOptions: { connect: true, mute: false },
  videoOptions: { localVideoOn: true },
  sessionIdleTimeoutMins: 40,
});
```

Those fields are `sessionName`, `token`, `userName`, `audioOptions`, `videoOptions` and `sessionIdleTimeoutMins`. The `token` holds the Video SDK JWT, which the backend signs before the app builds this config. Aiko substitutes her own session name, user name and JWT for the sample values.